**`Remote Control could not renew this computer's connection`**

`Remote Control could not renew this computer's connection` is a Claude Code warning printed in the terminal that runs `claude remote-control`. It appears when that server can't use your claude.ai login to renew its connection's credential before the credential expires. The last sentence states how long the current credential still works, or that it has already expired. For example:

```text
Remote Control could not renew this computer's connection: claude.ai did not accept the sign-in it uses. Run `claude /login` to sign in again. The connection keeps working for about 26 hours; if it still cannot sign in then, it stops.
```